Someone setting up several plugins from Anthropic's claude-for-legal repository need not answer the company questions each time. The answers are saved once to `~/.claude/plugins/config/claude-for-legal/company-profile.md`, which the other legal plugins read. In `employment-legal`, the `cold-start-interview` skill handles both cases: when no profile is present, it collects the answers and creates the file from `references/company-profile-template.md` in the plugin root; when one is present, it summarizes the profile in a single line and moves to plugin-specific questions after the user confirms.